Maintenance checklists generated by a Java factory app sometimes stop mid-sentence because Claude ran out of output room. Technicians need the complete list, so the developer wants an automatic second attempt with more space.

In the Claude Java SDK's beta tool runner, a truncated turn has the stop reason `max_tokens`. Calling `setNextParams()` in the loop keeps that message out of history, so the next iteration re-sends the same conversation prefix with a larger budget. This code doubles the limit up to 8192 and breaks out at that ceiling:

```java
long ceiling = 8192;

for (BetaMessage message : runner) {
    if (BetaStopReason.MAX_TOKENS.equals(message.stopReason().orElse(null))) {
        long current = runner.params().maxTokens();
        if (current >= ceiling) {
            break;
        }
        long doubled = Math.min(current * 2, ceiling);
        runner.setNextParams(runner.params().toBuilder()
            .maxTokens(doubled)
            .build());
    }
}
```

Mutating only on the `max_tokens` branch keeps the loop converging. Normal turns are appended automatically, and the runner exits when there are no more tool calls.